**My assumption is that Claude's Amazon Location Service plugin takes no position on approach and just explains the APIs. Correct?**

That assumption is mistaken, because the plugin emphasizes best practices. Its listing in the Claude plugin marketplace names two examples. The first is using resourceless operations, which it favors as a way to reduce deployment complexity. The second is using the bundled JavaScript client, which it favors for simplified web integration. Beyond those recommendations, the Amazon Location Service plugin includes reference documentation on avoiding common pitfalls when adding maps, search, routing and other geospatial features to an application.